Out of habit, a developer writing an agent for a parking meter backend puts a quoted name after `Model:` and moves on to the next line. His editor underlines it straight away.

When creating an agent with Claude Managed Agents in the Go SDK, the `Model` field of `anthropic.BetaAgentNewParams` is filled with a struct instead of a bare string. The struct is `anthropic.BetaManagedAgentsModelConfigParams`, and the model's name goes in its `ID` field. For `claude-opus-5-6`, the call looks like this:

```go
agent, err := client.Beta.Agents.New(ctx, anthropic.BetaAgentNewParams{
    Name: "Parking Backend Helper",
    Model: anthropic.BetaManagedAgentsModelConfigParams{
        ID: "claude-opus-5-6",
    },
    System: anthropic.String("You are a helpful coding assistant."),
})
if err != nil {
    panic(err)
}
```

The model is set on the agent object along with the system prompt and tools, and sessions started from that agent refer to it by ID.